**Q: My function ran and I have its output. How do I give that back to Claude, and under which role?**

Send it in a user-role message as a `tool_result` block. The Claude Cookbook customer service agent recipe (April 3, 2024) builds three messages in Python for the follow-up Claude API call: the original user message, Claude's reply as the assistant turn, and the result.

```python
messages = [
    {"role": "user", "content": user_message},
    {"role": "assistant", "content": response.content},
    {
        "role": "user",
        "content": [
            {
                "type": "tool_result",
                "tool_use_id": tool_use.id,
                "content": str(tool_result),
            }
        ],
    },
]
```

`tool_use_id` takes the `id` of the `tool_use` block in which Claude requested the tool. The client-side tool's output passes through `str()`, so a dictionary or boolean travels as a string.